**Someone mentioned "graduating" AI agents in connection with Cyera. What's meant by that?**

The idea comes from Joe Tustin, Cyera's Principal Technologist for Applied AI, who raised it while discussing the company's use of Claude Cowork. He suggested that agents may need a graduation process, in which an agent moves from something one person uses to something the whole business can use without that person's help. Tustin offered it as a possibility, saying "maybe" such a process needs to take place. His concern was productive personal agents whose owner goes on vacation and closes the laptop. He defined the term this way: "Graduation is an earned process that uses traditional software engineering gates to make sure agents last."